A backend developer at a telehealth startup has a working prototype that summarizes visit notes by sending them to Claude from her own code. So far she has used made-up notes, and she wants to switch to real ones.

Using Anthropic's first-party (1P) API with protected health information (PHI) takes two steps, in order. First, the organization's Primary Owner signs a Business Associate Agreement (BAA). Then the organization reaches out to its Anthropic contact or to Anthropic's Sales team to get this turned on. A signature without that follow-up leaves the setup incomplete.

She also has to review what her prototype calls, because the BAA does not cover every API feature. Anthropic's HIPAA-ready offering Implementation Guide, on the Anthropic Trust Center, gives the full list of eligible and non-eligible features, and she can compare her integration against it before sending real notes.